# Review of a draft summary of the Anthropic Interviewer privacy terms

A writer drafted three sentences summarizing the Supplemental Anthropic Interviewer Privacy Policy, which applies to participants in Anthropic research studies, surveys, and interviews. Study Participation Data is that policy's name for participants' responses and the associated study metadata, account data, and participation metadata. Each sentence needed a correction.

> Draft 1: "Interview data is always kept apart from the rest of your account."

This is inaccurate. Anthropic may combine Study Participation Data with other data from the participant's account for aggregated analysis. The revision should state both the combination and its purpose.

> Draft 2: "Anthropic publishes only overall findings and never what participants said."

The claim is too narrow, because responses as well as findings may be published or otherwise made available. The qualifier to keep concerns form: the material is aggregated, de-identified, or anonymized. It is also worth naming the subjects mentioned, which include research into how Anthropic's Services are used and AI safety research.

> Draft 3: "Anthropic relies on your consent alone when it uses this data for optional features."

A legal basis and a condition are both missing. For providing, maintaining and facilitating optional services and features that enhance platform functionality and user experience, two bases are given. One is consent, which applies where it is requested at the point of collection. The other is legitimate interests.

> Revised: "Anthropic may combine study data with other account data for aggregated analysis, and may publish aggregated, de-identified, or anonymized findings and responses. For optional features it relies on legitimate interests and, where requested at collection, consent."